Between scheduled checks, hours can pass before a fleet-maintenance platform notices that Anthropic changed a trucking client's approval. Its developer wants a push notification to shorten that gap.

An organization webhook provides one for Enterprise Frontier Safeguards (EFS): it sends an event when a customer's status might have changed. In the Claude Console, the developer subscribes a webhook endpoint to **Program status updated**. With the API, the event name goes in `enabled_events`:

```json
"enabled_events": ["user_profile.program_status_updated"]
```

Java and PHP spell the field `enabledEvents`, while C# and Go use `EnabledEvents`.

Organization webhooks exist only on Claude Platform. An organization that is approved to offer EFS usually doesn't need to request access to them. These events leave some changes unreported, so the scheduled check of each client's `programs.efs` keeps running alongside them.